**Q: An unlink failed with 503 on Friday. I reran it Monday and got `200` with an empty `revoked_connection_ids`. All clean now?**

Not necessarily. For Linked billing, part of the Claude Platform OAuth beta, repeating `POST /v1/user_profiles/{id}/unlink` with backoff after a `503` works within a day of the first request. After a day, a repeat can return `200` with an empty list without revoking what's left of the connections that the failed request ended. Those connections can keep OAuth tokens or billing access.

A retry inside the day has its own catch: it also ends any connection the customer made since. To finish your cleanup, send a revocation request to `auth.claude.com` for each `connection_id` you had stored before Friday's call, which works at any time.